**Internal use or Customer use: classifying a linked cloud account**

A linked cloud account is an AWS account, Google Cloud project, or Azure subscription that has been verified and linked to an Anthropic organization in Anthropic's Verification Portal. When the account is an AWS account or a Google Cloud project, the portal can ask one more question after you grant verification access: what is the account used for? It offers two answers.

**Internal use** describes Claude working for you or your own team. The typical cases are assistants, coding help, and data analysis.

**Customer use** describes a product or service used by people outside your business. The definition is wider than it first sounds. A product counts as customer use when it costs nothing, and it also counts when the end users have no way to prompt the model themselves. What decides the category is whether outsiders use the product or service.

The answer has two consequences. First, certain access levels are available only to accounts classified as **Internal use**, so the classification affects what the account can get. Second, the answer isn't a setting that you can edit afterward on your own. Changing it later takes Anthropic support.

A company that has both kinds of workload should keep them in separate cloud accounts, with internal use in one and customer use in another. Each account then has a single accurate answer to give when the portal asks.